# Checklist: choosing a Claude model for a research agent's toolset

A research agent needs to search the web, fetch pages, run analysis code and call a slow internal database. For each need, look up the candidate model's `capabilities` object in the Models API.

1. **Searching the web.** Read `server_tools.web_search.supported`. A `true` value says that the model takes at least one version of the web search tool, which may not be every version. An administrator can also disable web search for the organization, and a request using it can then fail.

2. **Fetching pages.** `server_tools` has no answer here. It covers only web search and code execution, and leaves out other server tools such as web fetch.

3. **Running code.** Read `server_tools.code_execution.supported`, again meaning one version or more. Skip the summary flag `server_tools.supported` for this step, because web search support alone makes it `true`.

4. **Letting that code query the database tool.** This is programmatic tool calling, in which code run by Claude in the code execution tool calls other tools from the request. Its flag is the top-level `code_execution.supported`. Step 3 passing does not settle it: Claude Haiku 4.5 shows `true` under `server_tools.code_execution` and `false` at the top level.

5. **Replying before the slow query finishes.** Async tools allow an immediate reply to the tool call, with the result delivered afterward. Read `async_tools.supported`. If it is `false`, keep the `wait_20261101` tool and any `tool_result` block with `status: "running"` out of the request, or expect a 400 error.

6. **Planning for refusal anyway.** With `async_tools.supported` at `true`, rejection is still possible, for instance for a call that can't be async or for an organization that has HIPAA readiness enabled.